**How to change the columns of a hillclimb report without a custom adapter**

A hillclimb report (`report.html`) is rendered from `state.json` in the `hillclimb/v2` schema. Besides graded metrics, it surfaces runtime fields, each described by a `PerfField`:

```ts
{ id: string, label?: string, unit?: string }
```

When `perf_fields` is absent, the renderer falls back to six defaults: `cost_usd`, `in_tokens`, `out_tokens`, `web_searches`, `tool_calls` and `latency_s`. To show a different selection, you can keep the built-in adapter.

1. Open or create `.claude/hillclimb/<flow>/_state.json`, where `<flow>` is the flow being evaluated.
2. Add a `perf_fields` array listing the runtime fields you want.
3. Add a `metrics` array if you also want to control the graded criteria.
4. Rebuild the report. The built-in adapter passes both arrays through from that file when they are present.

```json
{
  "perf_fields": [
    { "id": "cost_usd", "label": "Cost" },
    { "id": "latency_s", "label": "Latency", "unit": "s" }
  ],
  "metrics": [
    { "id": "correct", "kind": "binary" },
    { "id": "quality", "kind": "judge" }
  ]
}
```

Choose each metric's `kind` by the display you need. In this example `correct` is binary and will read as a percentage (n/N), while `quality` is a judge metric, shown as a float score with an `explanation` per rep (per repeated run of a case). The third option, `"float"`, is reported as mean±sd.